`max_attempts` caps the number of tries in the self-improvement loop of the Claude Cookbook's Text to SQL guide (September 23, 2024), where Claude is asked to rewrite SQL that failed to execute. The default is 3, and the guide suggests adjusting it for the use case and performance requirements. The Python function returns `sql, result` at the first successful execution and `None, None` once every attempt has failed, so callers test the first value:

```python
final_sql, result = generate_prompt_with_self_improvement(user_query)
if final_sql:
    display(result)
else:
    print("Failed to generate a valid SQL query.")
```